On a cluster where GPU work is sent out as Kubernetes or Slurm jobs, complex re-predictions, monomer refolds, co-folds and controls all become batch jobs, submitted the way the session submits its other GPU work. Those are the Part A structure-prediction runs of binder-gauntlet, Anthropic's binder-validation skill in the anthropics/life-sciences repository; its Part B developability checks, superpositions and write-up remain in the session. As for files, Claude is told to leave the skill's folder untouched and use a working folder in the user's directory, such as `gauntlet/<target>/`, holding a sub-folder for each round.